**Q: Our Claude Desktop bootstrap server returns `inferenceGatewayBaseUrl` pointing at a different host, and the app acts as if we never sent it. We use device-code mode. What's going on?**

That is origin pinning. A bootstrap server is the HTTPS endpoint that returns each user's configuration. When no `bootstrapOidc` is set (device-code or request-headers mode), four keys must share the origin of `bootstrapUrl`, or Claude Desktop ignores the key: `inferenceGatewayBaseUrl`, `inferenceVertexBaseUrl`, `inferenceBedrockBaseUrl`, and `inferenceFoundryBaseUrl`.

Pinning reaches no further than those four. A response can still choose the inference provider, the account that receives requests, and MCP servers on other hosts. Pinning therefore doesn't replace securing the endpoint, and the bootstrap server needs protection in every mode.